`server_fallback_hop` is an attribute of `claude_code.api_refusal`, the OpenTelemetry event that Claude Code logs when an API request returns `stop_reason: "refusal"`. It is `true` when the API's server-side model fallback already retried the refusal on a different model, which means the user did not see that particular refusal. It is `false` when the request ended in a refusal. If the fallback model also refuses, one turn can emit a `true` hop event followed later by a `false` final event.